**`gcloud kms keyrings create` and the CMEK key that follows**

`gcloud kms keyrings create` is the optional first gcloud CLI step in making a Google Cloud KMS key for Claude's customer-managed encryption keys (CMEK); it is skipped when a key ring is being reused.

```bash
gcloud kms keyrings create <your-keyring-name> \
  --project=<your-project-id> \
  --location=<region>

gcloud kms keys create <your-key-name> \
  --project=<your-project-id> \
  --location=<region> \
  --keyring=<your-keyring-name> \
  --purpose=encryption \
  --protection-level=hsm \
  --labels=anthropic-org-<ORGANIZATION_UUID>=true
```

The second command creates the key. `<ORGANIZATION_UUID>` is the Anthropic organization ID in lowercase.